Thinking block clearing is the Claude Platform feature that recovers context occupied by old reasoning. Thinking blocks are the response blocks produced when Claude works through a problem before answering. Once an app adds them to the conversation history, they stay there and count as input, so they take up context alongside the user messages and the answers. Clearing the earlier blocks frees that space again.